The compose-outreach skill belongs to the partner-built Common Room plugin in Anthropic's knowledge-work-plugins GitHub repository, and it drafts personalized outreach messages from Common Room signals. It includes a fallback for thin data. If Common Room returns little on the target, meaning no activity, no scores and no Spark (the contact summary that covers persona, background and influence signals), the skill tells Claude to treat web search as the personalization source for the outreach.